**One issuer cannot distinguish between your accounts**

An authorization server often hosts many accounts, and an organization may own more than one of them. Under workload authorization grants, a Claude Managed Agents beta, that organization presents the same issuer whichever account it means. An account identifier such as `acme-sandbox` on the `wag` credential resolves the ambiguity so that the token is issued for the correct account. It goes in `aud_tenant`, meaning "audience tenant" (`AudTenant` in Go and C#, `audTenant` in PHP and Java).